**Q: I'm new to working with agents. How does Ramp want its people to phrase requests to them?**

Ramp wants people to say what needs to get done and leave out how to do it. Ramp CTO Rahul Sengottuvelu explained in an Office Hours conversation with Boris Cherny of Anthropic that the company focuses on the default experience, which he called "the iPhone experience": you open it up, there is a text box, and you state the goal. "The prompts must be declarative," he said, meaning they name the outcome and do not instruct the agent to work in a certain way. His examples were short: implement this feature, fix this bug, or help this person out.